**Plenty of our people use Claude in one-off chats that don't belong to any project. Are those left out when I report usage by tag?**

They can be included. On December 16, 2026, the Usage and Cost Analytics API gained the ability to break down usage and cost by tag across projects and also across the chats and sessions outside them. A tag is a label such as a cost code. A report by tag can therefore cover project work together with standalone chats and sessions.

Check availability first: this capability was released in beta, and only for eligible Claude Enterprise organizations. If your organization isn't on Claude Enterprise or isn't eligible, the release doesn't apply to it.